# Four mistaken beliefs about Inference hooks file protection

Claude Enterprise organizations use Inference hooks to have an AI security server approve or deny prompts, tool calls and, in beta, uploaded files. Each belief below is wrong.

**"Block the request will catch a server that doesn't understand files."** It won't. **Failure handling** governs an unreachable or slow server, and a server without file-frame rules is neither. The protocol directs it to allow frame types it doesn't recognize, so it normally replies `allow` and every file passes, whatever **Failure handling** says. Update the server before enabling **Check files**.

**"Block the request means nothing goes uninspected."** **Requests inspected (%)**, under **Rollout**, samples traffic from 0 (inspection off) to 100 (everything). Requests and files outside the sample proceed with no inspection, even under **Block the request**. The roll happens once per request for its whole conversation turn, so one conversation can mix inspected and uninspected turns.

**"Allow with no check is harmless for big files."** Under **Files over the limit**, that option passes a covered oversized file with no file frame at all, so a member can dodge the check by padding a file past the limit. The alternative, **Block (default)**, refuses the file, except in shadow mode or outside the rollout percentage.

**"The settings page will warn us if file checks disappear."** An organization that moves to a HIPAA-ready Enterprise plan loses its file checks, and the settings page shows no notice. On that plan, and for a few other organization types, the file settings are not shown and **Check prompts and tool calls** cannot be switched off.